The `api_key:` argument of `Anthropic::Client.new` in the Anthropic Ruby SDK sets a specific Claude API key, and it is meant only for cases where one particular key must be injected. Without it, the client resolves credentials from the environment: `ANTHROPIC_API_KEY`, `ANTHROPIC_AUTH_TOKEN`, or an `ant auth login` profile. Prefer that argument-free form for local development, and don't hardcode a key.

```ruby
client = Anthropic::Client.new                          # from the environment
client = Anthropic::Client.new(api_key: "your-api-key") # only to inject a specific key
```